A tram operator's timetable agent saves current remarks in `/notes/` and retired ones in `/notes-archive/`. To show planners the current set, the developer fetches every path and filters by string start, which keeps letting archived items through.

The list call for a Claude Managed Agents memory store (beta; persistent text documents, each addressed by a path) can do the scoping itself. Its `path_prefix` parameter picks one directory and compares whole path segments. With `/notes/`, the result includes `/notes/todo.md` and leaves out `/notes-archive/todo.md`. The value must end with `/`, so `/notes` alone isn't a valid prefix. In Python:

```python
page = client.beta.memory_stores.memories.list(
    store.id,
    path_prefix="/notes/",
)
for item in page.data:
    print(item.type, item.path)
```